**Q: My catalog is a flat shopping feed with no parent products. Can it fit the family and variant model in Claude Commerce Agents?**

It can, and the backend guide in anthropics/commerce-agents covers it among three catalog models. In a feed where every row is a purchasable SKU and siblings share a group key, you synthesize the family: a prefixed group key as its id, the first row's title and image, and options collected from the rows. Each row becomes a variant. With parent and child records where the parent is not purchasable, the parent is the family and each child a variant. With a product shell that always has variants, a one-variant product is served as plain, under the variant's id with no options.